**Matching downloaded document text to its hash**

Text fetched from the Claude API compliance endpoint `GET /v1/compliance/apps/projects/documents/{document_id}` arrives in a field named `content`. Encoding that text as UTF-8, hashing it with MD5 and writing the digest as lowercase hex produces a value that the API also supplies for the same project document. It is the `md5` field, returned by the sibling endpoint Get project document metadata at `GET /v1/compliance/apps/projects/documents/{document_id}/metadata`.